Before automating anything, a site reliability engineer wants to attach one Claude Tag Bundle to one Slack channel from his terminal and look at the response. The beta Attach Bundle endpoint of the Claude API can be called with curl. `$BUNDLE_ID` holds the Bundle's `capp_` identifier, and the JSON body has `type` and `slack_channel_id` at its top level, with no wrapping object. The channel identifier is the channel object's `id`, not Slack's `channel_id`, and the channel must already be set up.

```bash
curl https://api.anthropic.com/v1/organizations/claude_tag/bundles/$BUNDLE_ID/targets \
    -H 'Content-Type: application/json' \
    -H 'anthropic-version: 2026-10-21' \
    -H 'anthropic-beta: experimental-claude-tag-2026-10-21' \
    -H "Authorization: Bearer $ANTHROPIC_API_KEY" \
    -d '{
          "slack_channel_id": "slch_01SvpyRQK3nN6eH9uhRA7n1q",
          "type": "slack_channel"
        }'
```

A 200 response returns the Bundle Target, the record of the attachment.